# Handover memo: the nightly job that calls Claude from Java

You are taking over a scheduled job built on the Anthropic Java SDK. Three parts of it touch the Claude API in ways worth knowing before the first change.

**Batch work.** The job uses batch processing, and everything related to message batches starts from `client.messages().batches()`. Look under `messages()` on the client when you need to list batches and paginate through them.

**File retrieval.** One step downloads a file and writes it out. A download returns a binary `HttpResponse`, and the content is read from `response.body()` inside try-with-resources. Here `params` holds the download's parameters and `path` is the destination:

```java
try (HttpResponse response = client.files().download(params)) {
    response.body().transferTo(Files.newOutputStream(Paths.get(path)));
} catch (Exception e) {
    throw new RuntimeException(e);
}
```

`transferTo` works with any `OutputStream`, so the destination is easy to change. When the target is simply a file, `Files.copy(response.body(), Paths.get(path), StandardCopyOption.REPLACE_EXISTING)` is the alternative.

**Reporting a request to Anthropic.** Include the request ID in any such report. It is the value of the `request-id` response header. The SDK provides it through `requestId()` when a call uses a raw response, which is why the job's direct message calls are written this way, with `messageParams` as the `MessageCreateParams`:

```java
HttpResponseFor<Message> raw = client.messages().withRawResponse().create(messageParams);
Optional<String> requestId = raw.requestId();
```

If you remove `withRawResponse()` during a cleanup, the call no longer returns the object that has `requestId()`.